The beta `mcp-client-2026-09-15`, available for the MCP connector on the Claude API and on Claude Models on Google Cloud (Anthropic managed), changes what can sit at the front of a response. If the API fetched any MCP server's tool list for that response, the `content` array begins with `mcp_tool_listing` blocks, one for each server fetched. The model's own output follows them. A Python parser working on the decoded JSON response can step past them like this:

```python
model_blocks = [
    block for block in response["content"]
    if block["type"] != "mcp_tool_listing"
]
```

Filter only for reading. The assistant message that goes back into the history keeps these blocks.